One unreliable verifier should not be able to sink a correct proof, yet a second objection should count as decisive. Uneven thresholds meet both aims, with refutation taking 2 verifier votes and confirmation taking 4. A proof that draws a lone dissent therefore is not refuted by it, while one that draws two is. Anthropic's math-olympiad skill for competition math, in the claude-plugins-official repository, calls this rule its asymmetric vote.